The Configuration Interaction Audit, part of the attack-surface-analysis skill in the Claude Security plugin for Claude Code, limits its findings to joint effects of options that the developer did not intend. Its example is enabling two features where something about one leaves the other unusable with its code still reachable, or implicitly disables a security-sensitive part of it. A self-describing disable switch is of no interest, whether alone or combined with other options, since its effect is the documented intent.